A sales manager at a make-to-order plant is about to send a quote and worries that the shop's working notes on machine time will go out with it. He also wants to know what those notes contain.

In the `quote-build` skill of Anthropic's Claude for Manufacturing plugin, that detail belongs to the internal sheet. Under the skill's hours ladder, which ranks where machine hours come from, each operation on that sheet carries:

- its rung, meaning its level on the ladder
- its path
- its cutting-data basis
- its setup and run, stated separately
- a range
- the variance against every other source of hours that exists

The detail is there so that an estimator can judge how far to trust each number. None of it reaches the customer, because the customer quote carries only prices.